Entendre is a plugin listed in Anthropic's Claude marketplace at claude.com/marketplace/plugins/entendre, where it carries the tagline "Manage accounting and reporting with agents". The listing describes it as a connection between Claude and Entendre's Unified API. Once that connection is in place, a user can work across their accounting data from a single conversation with Claude.